**Hi! Total beginner here. I ran an agent with the Python Agent SDK a little while ago and never wrote down the session ID. Can I still look at the messages from that last run?**

Yes, with two calls. `list_sessions(limit=1)` fetches the most recent session, because results come newest first. You then hand its `session_id` to `get_session_messages()` and loop over what comes back:

```python
from claude_agent_sdk import list_sessions, get_session_messages

sessions = list_sessions(limit=1)
if sessions:
    messages = get_session_messages(sessions[0].session_id)
    for msg in messages:
        print(f"[{msg.type}] {msg.uuid}")
```

The `if sessions:` line keeps `sessions[0]` from failing on an empty list. Each printed line shows the role (`"user"` or `"assistant"`) and the message's unique identifier. With no `directory` argument, the listing spans all projects. Both functions are synchronous.